**How many ready-made legal plugins for Claude does Anthropic's guide present, and which areas do they cover?**

Twelve. Anthropic's deployment guide for the legal industry, introduced on May 15, 2026, presents 12 pre-built practice-area plugins for Claude. They span nine named areas of work: Commercial, Corporate, Employment, Privacy, Product, Regulatory, AI Governance, IP, and Litigation. The plugins come pre-built, and Anthropic describes its practice-area plugins, along with connectors, as purpose-built for legal work. In the guide, plugins also appear alongside connectors, skills, and subagents as ways to customize Claude to a firm's or in-house team's playbooks, precedent, and house style.